**Are documents and citations banned on Claude API version `2026-10-21`? A colleague told me so after seeing some 400s.**

Your colleague overstated it. The 400s on API version `2026-10-21` concern where those blocks sit in the conversation, and two specific placements are refused:

- a `document` content block placed directly in an `assistant` message
- a `text` content block whose `citations` is non-empty, placed in a `user` message

Each rule pairs a block with a message role, so check both when reading a failed request. Look through the `messages` array for assistant turns that hold a `document` block and for user turns whose `text` blocks still carry citations. These are validation errors, and resending the same body returns the same 400.